**Q: Which permissions did the Zoom MCP meeting tools complain about when they were missing? I'm setting up meeting search and meeting assets.**

The partner-built Zoom plugin for Claude (anthropics/knowledge-work-plugins) records the exact missing-scope errors observed in testing in its MCP error reference. A scope is a permission attached to the access token. For the tool `search_meetings`, the missing-scope error named `meeting:read:search`. For `get_meeting_assets`, it named `meeting:read:assets` or `meeting:read:assets:admin`. These are results from testing, and the plugin's debugging checklist advises verifying the exact MCP-specific scopes rather than only adjacent REST scopes.